Making sure that voice AI optimizes for human wellbeing and builds genuine trust with users as it becomes ubiquitous is the shared aim stated in an Anthropic customer case study. The partners in that aim are Anthropic and Hume AI. Alan Cowen, who founded Hume, called both of them mission-driven and research-based, "with strong scientific cultures and a long-term focus on AI alignment."